**Briefing: access and secrets in the Control Plane plugin for Claude**

*Subject.* This briefing summarizes what the Claude marketplace listing for Control Plane, a platform that runs containerized apps, says about permissions, secrets, and cloud access. The statements below are the listing's own claims.

*Scope of the connection.* When a user connects, they grant access to particular organizations. The Control Plane connector acts on those organizations and on no others.

*Secret values.* A secret value has two possible origins. Control Plane can generate it, or the user can enter it in the Control Plane Console. The chat is never the place where a secret value is supplied.

*Cloud access.* Workloads reach AWS, GCP, and Azure by way of the cloud accounts that the user has registered, and no keys are stored for that purpose. The listing makes this statement for those three clouds.

*Related tools.* Among the tools that the plugin lists, four concern access and security: `create_identity`, `create_policy`, `create_secret`, and `allow_workload_access`. They sit beside the tools that create, deploy, or delete resources, which include `build_image`, `deploy_app`, `deploy_sandbox`, `create_workload`, `create_gvc`, `create_domain`, `add_database`, `create_app_files_upload_link`, and `delete_resource`.

*Services and export.* Users can also install services from the Template Catalog, and they can export their setup to Terraform.